A bootcamp student added security headers to her whole local site to get high-definition video in an embedded Zoom meeting. Now moving between pages misbehaves, and she wonders how to keep both working during development.

The headers are COOP and COEP (`Cross-Origin-Opener-Policy` and `Cross-Origin-Embedder-Policy`), which enable SharedArrayBuffer but can break navigation. According to the zoom-meeting-sdk-web skill in Anthropic's knowledge-work-plugins repository, the official Zoom Meeting SDK Web samples use a two-server pattern for development for this reason. The main app runs on port 9999 and serves index.html with no isolation headers, so navigation works normally. The meeting page runs on port 9998 and serves meeting.html with isolation headers and SharedArrayBuffer support. The main server proxies `/meeting.html` to the meeting server:

```javascript
proxy: [{
  path: '/meeting.html',
  target: 'http://YOUR_MEETING_SERVER_HOST:9998/'
}]
```